**First week building with Claude and I learn best from working code. Where are the samples, and is there anything like a course?**

Both exist. The Claude Cookbook at platform.claude.com/cookbook collects code samples and patterns. If you would rather begin from a whole project, the starter apps are deployable projects to build on, kept in the GitHub repository `anthropics/claude-quickstarts`. Interactive courses are at academy.claude.com/courses. You may also come across Claude Code, which is an agentic coding assistant, with its own documentation at code.claude.com/docs. Given your preference for working code, the Cookbook and the starter apps are the closest match among these Claude Platform resources.